Every Thursday, the host of a pub quiz app needs questions about current events, along with references that settle arguments. So far she has copied articles into the prompt by hand.

The web search tool in the Claude API does the lookup. It is a server tool, meaning Anthropic runs it, so her code needs no search function. In the Python SDK, one entry in `tools` enables it:

```python
import anthropic

client = anthropic.Anthropic()
response = client.messages.create(
    model="claude-opus-5-6",
    max_tokens=4096,
    tools=[{"type": "web_search_20260209", "name": "web_search"}],
    messages=[{"role": "user", "content": "What is the latest on the Mars rover?"}],
)
print(response.content)
```

The entry's `type` is `web_search_20260209` and its `name` is `web_search`. Claude performs the search on Anthropic's infrastructure, and the cited results arrive in that same response, ready to become quiz questions.